**Questions to settle before deploying a Zoom RTMS integration**

The answers below reflect the RTMS webhooks reference in the Zoom plugin for Claude, part of Anthropic's knowledge-work-plugins repository.

*Which Marketplace app and credentials does a Video SDK integration need?*
It needs a Video SDK App in Zoom Marketplace, not a General App. Authentication relies on the SDK Key/Secret instead of an OAuth Client ID/Secret. After the connection is made, the WebSocket protocol matches the one for meetings.

*Can a webinar integration count on every participant's media?*
No. Panelists' full audio/video streams are available, but attendees are view-only and their individual streams may not be. RTMS does not expose Q&A or polls, and practice sessions are not documented for it.

*Where should workers run in production?*
The reference recommends routing webhooks to workers located in the same region as the Zoom server handling the stream.

*How does an app learn that region?*
The server URL, delivered in the `server_urls` field of a start event, contains an airport or region code:

| Location | Code |
|---|---|
| Frankfurt, Germany | `fra` |
| San Jose, California | `sjc` |
| Singapore | `sin` |
| Sydney, Australia | `syd` |
| Washington DC | `iad` |

*What code does the reference use to pull it out?*
It parses the hostname from the URL, splits on the hyphen, and removes digits from the part that follows:

```javascript
const hostname = new URL(serverUrl).hostname;
const region = hostname.split('-')[1].replace(/[0-9]/g, '');
```